`iam:PassRole` on the target role is required of whichever IAM principal sets an agent's `execution_identity`, the field naming the role that Managed Agents scheduled deployment runs (beta) use on Claude Platform on AWS. Two conditions go with it. No managed policy grants this permission, so it has to be granted some other way, and the role being passed must be in the same AWS account.